**Q: An unwanted Claude artifact invitation went to my old email, but my Claude account uses a newer address. I reported it from that account, so the invitation is declined now, right?**

It isn't. When you're signed in to Claude with an address other than the one that received the invitation, you report it from the invitation page, and the report blocks that person's invitations to the account you're using. This particular invitation isn't declined, so it can still be accepted.

To decline it as well, sign in with the address it was sent to and report it from there, using "Report this invitation" in the email or "Didn't expect this? Report this invitation" on the invitation page.